**Loading a channel that isn't on the Claude Code allowlist**

A newly written Claude Code channel (an MCP server that delivers webhooks, alerts or chat messages to Claude) won't register on its own during the research preview, because registration requires a place on the approved allowlist and custom channels lack one. Developers get past that check for chosen entries by confirming a prompt after starting Claude Code with `--dangerously-load-development-channels`. The channel stays on this flag throughout building and testing. Two limits apply: an organization's `channelsEnabled` policy is still enforced, and channels from sources you don't trust should not be loaded this way.